**Q: Which fields go in an Agent Skill evaluation? A sample would help.**

Anthropic's example for Claude Agent Skills is a data-driven JSON object with four fields:

```json
{
  "skills": ["pdf-processing"],
  "query": "Extract all text from this PDF file and save it to output.txt",
  "files": ["test-files/document.pdf"],
  "expected_behavior": [
    "Successfully reads the PDF file using an appropriate PDF processing library or command-line tool",
    "Extracts text content from all pages in the document without missing any pages",
    "Saves the extracted text to a file named output.txt in a clear, readable format"
  ]
}
```

`skills` names the Skill under test, `query` holds the task, and `files` lists the test files. `expected_behavior` is an array of statements that describe success and serve as a simple testing rubric. Currently there is no built-in way to run an evaluation like this; you can create your own evaluation system.